`max_tokens` as the `stop_reason` of a plain text answer needs no special guard in the Claude TypeScript SDK's beta tool runner (`client.beta.messages.toolRunner`). When the turn contains no tool call, the runner just ends the loop and returns the truncated text as the final message. The case that calls for stopping early is `max_tokens` on a turn that does carry a `tool_use` block.

```typescript
const message = await messageStream.finalMessage();
const hasToolUse = message.content.some((b) => b.type === "tool_use");
// !hasToolUse with "max_tokens": the loop ends with the truncated text
```